**The exposed Agent Proxy machine response**

The exposed Agent Proxy machine response is the incident procedure for Claude Code's self-hosted Agent Proxy when more than the Agent Proxy key may be exposed. Examples include the proxy's other files, its Kubernetes Secrets, and its cloud identity. In any such case, follow this procedure in place of the leaked-key response, which is meant for incidents where the key is the only thing that may have leaked.